Last week the Compliance API's remote session list showed several cloud runs of a Cowork scheduled task. Today they are gone, their transcripts cannot be fetched, and the Activity Feed has nothing about it. One action by a user in the Claude Enterprise organization can account for all of this: deleting the scheduled task. That action deletes the sessions its runs started, the Compliance API cannot bring them back, and the feed keeps no record of the session deletions.